A backend lead is porting a large service to a new language and has just watched the last file get translated. She wonders whether to start a full compile pass now. Anthropic's Claude Code Migration Kit (GitHub repository anthropics/code-migration-kit-with-claude-code) covers this moment with `prompts/05-survey-build.md`, the prompt for Step 4. It is used after the translation queue is empty. Its prerequisite is that the Step 3 queue stands at zero, which she confirms with this command:

```
queue_runner.mjs status
```

One condition cancels the step. If Step 4 dissolved into Step 3, as the kit's README describes, the prompt is to be skipped entirely, because the cheap referee that checks the code already ran in-loop during Step 3. She first works out which case her migration falls under, and runs the prompt only if Step 4 is still a separate step.